Materials for students at various ability levels can take a teacher hours to prepare, and one education platform brings that down to minutes, according to Anthropic. On the same platform, assignments are generated only after Claude-powered agents have researched the topic, with sources supplied so the content can be verified. Student reports stay current in real time, drawing on performance data analyzed by AI. The platform is Dolly, built for UK teachers.